The `async_tools` field belongs on new deployments in Claude Managed Agents (beta). With the value `{"type": "enabled"}`, the session that each scheduled run creates has async tools. Enabling them changes how a client answers calls, so client code serving those sessions is affected. In the JSON body of a create request, the field looks like this:

```json
"async_tools": {"type": "enabled"}
```